**Rollback in the Plugins API**

Rollback for an organization-owned Claude Enterprise plugin uses the ordinary version-selection endpoint, `POST /v1/organizations/plugins/{plugin_id}`. Set `served_version_id`, the pointer to the version members are served, to an earlier version. To roll forward, set it to a later version in the same way. Choosing a version with this request pins the plugin, and a pin is permanent: from then on, new versions uploaded through the API are stored but not served until someone chooses them.